`supplier-quote-request`, a skill in the Claude for Manufacturing plugin, requires no connector: it runs on an uploaded drawing, pasted quantities and pasted bids. It can also read the plant's ERP system, either Oracle NetSuite or Infor M3, for the item master, usage history, vendor records and purchase-order history. From Microsoft 365 it can read drawings, specifications, templates and supplier replies.